**Matching `aws:SourceArn` to the workspace**

`aws:SourceArn` is the key policy condition to inspect when attaching a customer-managed encryption key (CMEK) fails on Claude Platform on AWS and the policy doesn't list workspaces. It has to match the ARN of the workspace you're attaching the key to. Don't remove the condition to get past the failure. A policy that does list workspaces calls for a different fix: add this workspace to each list.